Last week Nadia tested whether her department's GitHub plugin marketplace would load into claude.ai. Now her manager wants to see the results, and she is searching for a way to fetch them again.

There is none. Validate Plugin Marketplace Repository (`POST /v1/organizations/plugin_marketplaces/validate_repository`) returns a `BetaPluginMarketplaceValidationReport` object, whose `type` is `plugin_marketplace_validation_report`. It is a report and not a stored object, so nothing in it can be retrieved afterwards. Nadia can run the check again and save the response body herself.

The report's fields include `valid`, `commit_sha`, `ref`, `total_plugin_count`, `manifest_error`, `manifest_error_code`, `plugin_errors` and `plugin_warnings`. To test the same code as last week, she can pass that commit's full 40-character SHA as the request's `ref`.

The endpoint is in the Plugins API, which is open to Claude Enterprise organizations only. It is not offered to Claude Platform (Claude Console) organizations or to organizations with HIPAA readiness enabled.